`issuer_url` is the field on an Anthropic federation issuer, the record that registers a token issuer such as your Microsoft Entra tenant for Workload Identity Federation with the Claude API. Its value must match the `iss` claim of the presented Entra token exactly, or the exchange fails. A v2.0 Entra token has this issuer:

```
https://login.microsoftonline.com/<TENANT_ID>/v2.0
```

Decode the token and read its `ver` claim to learn whether it is a `1.0` or `2.0` token.